Secrets belong on the server alone, and a developer should consider limiting what the app stores in memory to short-lived meeting tokens. Those two pieces of advice apply to iOS apps built with the Zoom Meeting SDK, and only the first is stated as a firm rule. They come from the notes of the iOS Meeting SDK environment-variables reference in the partner-built Zoom plugin, hosted in Anthropic's anthropics/knowledge-work-plugins repository.